An iteration of the tool runner, the beta SDK helper that drives Claude's agentic loop, has four stages in a fixed order. First, the runner sends its current state to the Messages API as a request. Second, it yields the response message to the body of your loop. Third, your loop body executes, free to read that message and, if it wants, to change the runner's state ahead of the next API call. Fourth, once the body returns, the runner checks whether your code modified the message history.